A log analysis tool in Ruby opens each log file and hands the open descriptor straight to `anthropic.files.upload`. The developer sees that his message calls to the Claude API get further attempts after a dropped connection, while these uploads fail on the first one.

The Anthropic Ruby SDK accepts a raw `IO` descriptor for a file upload, but doing so disables retries. The library can't tell whether the descriptor refers to a file or a pipe, and a pipe cannot be rewound to send its data again. Even a descriptor for an ordinary file on disk therefore loses retries.

Since these logs live on disk, he passes a `Pathname` instead, which also sends the file name and avoids paging a large file into memory:

```ruby
anthropic = Anthropic::Client.new
require "pathname"

file_metadata = anthropic.files.upload(file: Pathname("/path/to/file"))
```